**An older database and a gateway rollout**

A database administrator has been asked to provide storage for the Claude apps gateway. Her available servers run PostgreSQL 12, and a colleague's notes say that version 14 is the lowest one the gateway supports. She needs to know whether to plan a database upgrade first.

Her colleague's notes describe the earlier requirement. Claude Code 2.1.290 changed the Claude apps gateway's minimum supported PostgreSQL version from 14 to 11. Since 12 is above the new minimum of 11, her servers meet the version requirement as of that release.

The figure depends on the release, so she should confirm which one is being deployed. Before 2.1.290 the minimum was PostgreSQL 14, and with 2.1.290 it became PostgreSQL 11. A server older than 11 is still below the supported minimum.